**How do I see which processes Claude Desktop's SSH sessions are running on a remote box?**

On a Linux or macOS remote machine, log in as the user that Claude Desktop connects as and run:

```bash
pgrep -fl "$HOME/.claude/remote/"
```

The output lists two kinds of process: Claude Code, and Desktop's helper program, which is named `server`. How you recognize Claude Code depends on the operating system. On macOS, look for a path under `ccd-cli/`. On Linux, look for a version string such as `2.1.321-3fb3e65`. The list isn't complete for everything a session started, because programs that Claude Code left in the background don't appear in it.